**Q: I'm new to the Claude API's beta organization reference and I see a section called "Apps." What does it actually cover?**

The Apps section, at platform.claude.com/docs/en/api/beta/organization/apps, documents beta endpoints that all sit under `/v1/organizations/apps`. They deal with three things: project tag keys, the values on a tag key's list, and the tags on a project.

There are six endpoints in total. Two read tag keys (List Project Tag Keys and Get Project Tag Key). Two work with a key's values (List Project Tag Values and Add Project Tag Value). The last two handle an individual project's tags (Get Project Tags and Update Project Tags). The tag key and value paths start with `/v1/organizations/apps/project_tag_keys`, and the project paths start with `/v1/organizations/apps/projects`.